Standard-definition-only video, missing virtual backgrounds, degraded performance features and a gallery view that may display fewer participants are the limits a Zoom Meeting SDK Web app faces when one browser capability is missing. Basic meeting functionality and WebRTC continue to work in that state. The partner-built Zoom plugin for Claude, in the knowledge-work-plugins repository from Anthropic, identifies the missing capability as SharedArrayBuffer, the JavaScript shared-memory API.